After a two-hour refactoring session, a backend engineer named Tomás wants to reread his opening request, skim forward through the middle, and then return to the newest output. He would rather keep his hands on the keyboard.

Claude Code's fullscreen rendering, a research-preview mode started with `/tui fullscreen`, handles scrolling inside the app and provides shortcuts for this trip:

* `Ctrl+Home` jumps to the start of the conversation.
* `PgUp` and `PgDn` move up or down by half a screen.
* `Ctrl+End` jumps to the latest message and re-enables auto-follow, the behavior that keeps the view at the bottom as new output arrives.
* The mouse wheel scrolls a few lines at a time.

On his Linux desktop Tomás presses `Ctrl+Home`, pages down with `PgDn`, and finishes with `Ctrl+End`. From a Mac keyboard, `Ctrl+End` doesn't reach Claude Code.